How to test controls under SOX 404 (Sarbanes-Oxley Section 404), select samples, meet documentation standards and classify deficiencies is covered by the `audit-support` skill, part of the Finance & Accounting plugin from Anthropic. For the month-end close itself, meaning the checklist, the order of tasks and their dependencies, status tracking and the activities that commonly fall on each day, the plugin includes a skill named `close-management`.